Query comprehension accuracy scores how correctly a Claude customer support chatbot interprets what customers ask, across various topics. To measure it, reviewers take a sample of conversations and assess whether Claude read several things properly, including the customer's intent, the critical next steps, and what a successful resolution looks like. The suggested goal is 95 percent or higher. It belongs to the group of metrics that evaluate Claude's performance on its defined tasks rather than business impact.